**Q: We already sent a demand letter drafted with the litigation-legal plugin, and now we need a supplemental demand. Should I edit `draft-v1.docx`?**

A: No. The demand-letters README of the Litigation Counsel plugin (`litigation-legal`) in Anthropic's claude-for-legal repository is direct on this point: "Never overwrite a sent draft." When a letter has been sent and needs revision, as with a supplemental demand, you start `draft-v2.docx` and leave the sent version untouched. The letter's folder then holds both versions:

```
demand-letters/[slug]/draft-v1.docx
demand-letters/[slug]/draft-v2.docx
```

The README's reason is that the history of versions is itself a useful record.